AWS SigV4 signing is how the Create External Key curl example authenticates on Claude Platform on AWS, in place of the Bearer API key used on the Claude API. The `--aws-sigv4` option names the region and the service `aws-external-anthropic`, `--user` passes the access key ID and secret access key, and the `x-amz-security-token` header carries the session token.

```bash
--aws-sigv4 "aws:amz:$AWS_REGION:aws-external-anthropic" \
--user "$AWS_ACCESS_KEY_ID:$AWS_SECRET_ACCESS_KEY" \
-H "x-amz-security-token: $AWS_SESSION_TOKEN"
```